# Questions and Answers: Claude on the Lindy Platform

**Why did Lindy make Claude its default model?**
Lindy, a platform for building AI agents that automate repetitive work, chose Claude after extensive evaluation. Anthropic's case study names Claude Sonnet 3.5 as the default. According to Luiz Scheidegger, Lindy's Head of Engineering, Claude models performed better in Lindy's evals and use cases. He said they navigated ambiguity in large context windows better and made better tool calls in complex workflows.

**Where did Claude stand out?**
Lindy's team found it particularly strong at handling deeply nested data structures that require nuanced reasoning. Calendar handling and natural language conditions were two areas where other models struggled, and they became Claude's strengths on Lindy's platform.

**Is there an example of calendar work?**
One executive founder used Lindy as an executive assistant to prep daily briefings and manage calendar conflicts. The founder said, "It feels like I'm delegating to a real team member."

**Can a Lindy customer pick another model?**
Yes, customers can select alternative large language models (LLMs). Scheidegger said that almost no one overrides the default LLM and that the vast majority of all model calls on the platform are for Claude.

**Which Lindy features are built on Claude?**
Besides its agents, Lindy launched two features powered by Claude. Autopilot is a native computer use capability. Agent Builder creates agents from simple prompts.